# Test plan: mocked authentication failures for a Compliance API client

A client for Anthropic's Compliance API needs fixtures for each way a credential can fail, because the status code varies with both the key and the endpoint. The accepted keys are the Compliance Access Key (`sk-ant-api01-...`) and the Console Admin API key (`sk-ant-admin01-...`).

| Case | Request | Mocked response |
| --- | --- | --- |
| 1 | No key, `GET /v1/compliance/activities` | 404 `not_found_error`, `Not found` |
| 2 | Developer API key (`sk-ant-api03-...`), same endpoint | Identical to case 1 |
| 3 | Valid key, nonexistent path | Identical to case 1 |
| 4 | No key or Developer API key, `GET /v1/compliance/organizations/{organization_id}/settings` | 401 `authentication_error` |
| 5 | No key or Developer API key, `GET /v1/compliance/organizations/{organization_id}/security_posture` | 401 `authentication_error` |
| 6 | Accepted key type that fails to authenticate, any endpoint | 401 Unauthorized |

**Assertion for cases 1 to 3.** The client must not claim a cause from the response alone. Its diagnostic should suggest checking the header and key first, then checking the path against the Compliance API reference when only that path fails.

**Assertion for cases 4 to 6.** On the settings and Security posture endpoints a 401 doesn't prove that the key type was right.

Add further fixtures if the client uses these features, since "fix your key" is the wrong hint for each:

- **Flagged message reads.** The request should carry an access token for flagged messages in place of a key.
- **Claude Platform on AWS, and Claude Models on Google Cloud (Anthropic managed).** The platform's credentials replace the key.
- **Transparency log endpoints.** A valid key can receive the bare `Not found` when no log is readable by that key.